**Getting `canUseTool` to fire when the classifier could approve (TypeScript Agent SDK)**

A developer marks an in-process MCP tool `always_ask`, yet the `canUseTool` callback stays silent and the call succeeds. If the session uses `auto` mode, the cause can be the auto mode classifier, which is able to approve the call on review. The fix is the `destructiveHint` annotation, passed as the last argument to `tool()`:

```typescript
{ annotations: { destructiveHint: true } }
```

With it set to `true`, Claude's calls go to the callback in `auto` mode. Leaving it unset counts as `false`. Policies such as `always_ask` need at least Agent SDK v0.3.301 and Claude Code v2.1.301.